Pandoc is the converter that the docx skill, a Claude skill shown in Anthropic's guide "How to create Skills," prescribes when Claude just needs to read the text of a .docx file. The skill has Claude convert the document to markdown, noting that pandoc preserves document structure and can show tracked changes:

```bash
pandoc --track-changes=all path-to-file.docx -o output.md
```

The `--track-changes` option takes one of three values: `accept`, `reject` or `all`.